Error charts for a fitness-coaching app on the Claude API show two features dying on February 19, 2026, and a third on April 20, 2026. The new maintainer suspects bad deploys, but no release went out on either day.

Model retirements explain the pattern. Two models were retired on the Claude API on February 19, 2026: Claude Sonnet 3.7 (`claude-3-7-sonnet-20250219`, deprecated October 28, 2025), which wrote workout plans, and Claude Haiku 3.5 (`claude-3-5-haiku-20241022`, deprecated December 19, 2025), which parsed exercise logs. That same day Anthropic deprecated Claude Haiku 3 (`claude-3-haiku-20240307`). A deprecated model is still functional, so the reminder feature lasted until Claude Haiku 3 was retired on April 20, 2026.

The maintainer should point the plan writer at `claude-sonnet-5-5` and both Haiku features at `claude-haiku-4-5-20251001`, the recommended replacements.